**Getting investment candidates from Claude that fit your philosophy**

Precision counts most when the task is building a screen or picking out investment candidates, because the companies Claude returns need to reflect your own investment philosophy and parameters. "Find me good value stocks" never says what good value is. Three stated tests do: a price-to-earnings (P/E) ceiling, a cash flow condition and a growth floor. Written out as a screening prompt, they read "Find companies with P/E below 15, positive free cash flow, and revenue growth above 5%."